A logistics copilot loads a long carrier-integration tool partway through a session, and its developer wants a prompt cache breakpoint there. To be thorough, he sets `cache_control` on the block that adds the tool and again inside the tool's definition.

Only one of those locations is allowed. Under the `inline-tools-2026-09-15` beta of Claude Platform's Messages API, on models such as `claude-opus-5-6`, a tool defined by value arrives in a `tool_addition` block of a `role: "system"` message. The `cache_control` field goes either on that block or in the `definition`, and not in both.

Whichever spot he picks, the marker counts toward the request's cache breakpoint limit. A deferred definition, one with `defer_loading: true`, can't carry `cache_control`.